# Pull request feedback: a desktop automation agent leaving Claude Opus 4.8

The change under review sets the model to `claude-opus-5-6` in a Messages API agent that uses computer use and the advisor tool. Four comments block the merge.

**1. Computer use is still on the old tool.** For Claude Opus 5.6, move computer use to the toolset and update the agent loop to match. This is required from Claude Opus 5, 4.8, 4.7, 4.6, 4.5, 4.1, and Claude Sonnet 5. A sibling service on Claude Opus 5.5 or Claude Sonnet 5.5 would have a narrower step: on Amazon Bedrock, swap `computer_20251124` for the toolset.

**2. The first turn forces a tool call.** Claude Opus 5.6 doesn't allow that, so use `auto`. The affected starting models are the same as in comment 1's first list. Removing sampling parameters (from Claude Opus 4.6, 4.5, or 4.1) and prefilled assistant turns (from Claude Opus 4.5 or 4.1) is a step for older code.

**3. The advisor was not revisited.** Name a supported advisor, and expect the advice to be encrypted. That applies from Claude Opus 4.8, 4.7, 4.6, and Claude Sonnet 5. Code from Claude Sonnet 5.5 or 5.6 instead replaces any Sonnet model it names as an advisor or a fallback.

**4. The parser ignores thinking.** Thinking is always on in Claude Opus 5.6. Handle thinking blocks in every response and budget for their tokens. The operator console shows the text between tool calls, so request summaries with `display` (`display_` in Ruby, `Display` in C# and Go). These steps cover Claude Opus 5, 4.8, 4.7, 4.6, 4.5, 4.1, Claude Sonnet 5.5, and Claude Sonnet 5.